`/claudeOrganization/invoke` is the ending of the base URL for organization-level routes on Claude Models on Google Cloud (Anthropic managed). HTTP requests that manage telemetry destinations, such as cURL calls, use that base URL. A telemetry destination is the OTLP endpoint configuration that receives OpenTelemetry spans. The SDK and the CLI can manage destinations too, and all three methods use Google Cloud credentials. CLI users skip `ant auth login` and clear CLI credentials such as `--profile` and `ANTHROPIC_API_KEY`.